A session that shows up as a separate entry on a new device can come from a newer zip file: when it changed on the old device after the previous export, Claude Desktop on third-party (3P) imports it as its own session. Reusing the original file normally duplicates nothing. Duplicates can occur if a session's attached or output files failed to copy the first time, or if the automatic copy later copied the imported data to a new configuration. A design or deck deleted on the new device returns when that same export file is imported again.